**Why two messages can get one response**

An application with an open Claude Agent SDK session, using streaming input, may send two messages and see Claude cover both in one response. That happens when the second message was sent while tool calls were running: delivery waits until those calls complete, and Claude then replies to both. The other possible outcome is a fresh turn for the second message, which occurs if the current turn ends first.